Turning a sales email into a typed value with the Claude Rust SDK follows one short sequence, here on Claude Opus 5.6:

```rust
#[derive(Debug, Deserialize, JsonSchema)]
struct ContactInfo {
    name: String,
    plan_interest: String,
    demo_requested: bool,
}

let client = Client::from_env()?;
let question = MessageParam::user("John Smith wants a demo of the Enterprise plan.");
let params = MessageCreateParams::builder()
    .model(Model::ClaudeOpus5_6)
    .max_tokens(1024)
    .messages([question])
    .build();
let response = client.messages().parse::<ContactInfo>(params).await?;
let contact = response.parsed_output?;
```

The struct describes the fields, and the builder holds the model, token limit and messages. Awaiting the call sends the structured outputs request. The deserialized `ContactInfo` is then taken, with a second `?`, from `response.parsed_output`.